**Calls to a tool that's no longer in the request**

An agent finishes its research phase, the application stops sending the search tool, and Claude Sonnet 5.6 still asks to search. This can happen even though the Messages API accepted the request. Omitting a tool partway through a conversation is treated as editing earlier turns, so it may also produce an error. To withdraw a tool from a running conversation, use the mechanism built for it instead: a `tool_removal` block, currently in beta.